**Q: My understanding is that in Anthropic's modernization approach the code changes come from lots of subagents working in parallel. Is that correct?**

That is correct. In "How to prepare for AI-driven code modernization projects" (September 2026), Anthropic's forward deployed engineers describe the agentic workflow as a custom Claude Code dynamic workflow that distributes the modernization across many smaller parallel subagent workstreams, and those workstreams produce the changes. Building and refining it is step five of six. The workflow is built around three things defined earlier: the target (the tech stack and behavior the modernized code must have), the certificate (the conditions a change must meet to be considered correct), and the promotion policy (the path by which certified changes reach production at the rate they are produced).